A program management director has seen AI help her company's developers and wants to know where a mature adopter took it next, and how it decided which suppliers to trust with that growth.

Anthropic's customer story says TELUS, the Canadian communications technology company, was expanding Claude's integration into operational areas such as finance, planning and program management. The story describes that expansion as guided by a commitment to responsible innovation, which included deliberately choosing partners aligned with TELUS's ethical standards. Justin Watts, Distinguished Engineer at TELUS, stated the company's position: "We're rooting for Anthropic because we believe responsible AI development must win out in the market." The expansion was under way when the story was written, so she should treat those three areas as a direction TELUS was taking and not as finished rollouts.